Her habit is to read the first thirty rows of the test file and call it reviewed. The file belongs to a stargazing app that answers questions through the Claude API, and those first rows all happen to concern the Moon.

Tier 2 of the case-set audit in Anthropic's eval health checklist sets a sampling rule. Draw twenty to fifty cases for a close read. If the cases carry a `tags` field, stratify across `tags[0]`, the first tag, so that the sample is spread over its values. If `tags[0]` does not exist, draw uniformly at random.

Her cases have first tags such as "moon", "planets" and "telescopes", so she stratifies on those. The per-case checks are then applied to that sample: for example, whether two independent domain experts would agree on pass versus fail, and whether a reference answer actually passes the grader.